A webhook URL registered for Claude Managed Agents has to answer the POST itself, without pointing the request elsewhere. Delivery does not follow a redirect, and a single `3xx` reply is enough to switch the endpoint off at once, even on the very first attempt. When this happens, the endpoint's `disabled_reason` reads `auto-disabled: endpoint URL returned a redirect (3xx)`.